**Q: Our `main` branch already has a classic branch protection rule. That's enough for Anthropic's Sentry autofix quickstart, right?**

No. The Sentry autofix quickstart in anthropics/claude-quickstarts doesn't accept a classic branch protection rule, because such a rule exempts repository admins by default and your token usually belongs to an admin. You need a GitHub ruleset. At startup the server checks that an active ruleset requires a pull request for the branch named in `GITHUB_BASE_BRANCH`, and it exits if it finds none.

The check exists because the agent's sandbox is able to push. With no ruleset, this command would bypass your review:

```bash
git push origin HEAD:main
```

Sentry would then resolve the issue on the next release.